Provision and Authorize are stages one and two of the seven-stage Zoom Phone lifecycle in the phone skill of the Zoom plugin, a partner-built Claude plugin in Anthropic's knowledge-work-plugins repository. Provision means the account has Zoom Phone, with SMS enablement as an optional extra. Authorize means an OAuth app has been installed and given the scopes for the Phone operations that the integration requires. The next stage after these two is Initialize UI.